**`ccr_agent_proxy_credential_rotated` after an OAuth renewal**

`ccr_agent_proxy_credential_rotated` reports that a Claude Tag credential's secret was replaced outside the Claude Tag API, but it isn't proof of a new credential `id`. For a credential of the `oauth2_authorization_code` kind, a sign-in or an automatic renewal records this Activity Feed event while the `id` remains unchanged. Such an event also carries no Bundle ID. A person entering a secret in claude.ai records the same event type, and that route does produce a new `id`. The Claude Tag API is a beta for Claude Enterprise organizations only.